A woman who runs a dog-walking service wants a booking app for phones and the web, but she cannot write code. A friend mentions Bubble, and she asks what kind of company it is and whether many people actually build on it.

Bubble is a no-code AI app development platform, meaning people create applications on it without writing program code. The Claude customer case study on Bubble lists it as a startup in the software industry, located in North America. According to that case study, Bubble has more than six million users, and together they have built more than seven million apps. That count covers both web apps and native mobile apps, the two kinds she has in mind for her bookings.